**Q: We haven't hooked up any tools to Anthropic's Engineering plugin yet. I assume the code review skill is useless until we connect our source control?**

That assumption is mistaken. The code-review skill in the Engineering plugin (anthropics/knowledge-work-plugins) has a standalone mode that always works without connectors. You paste a diff, give a PR URL or point to files, and the skill runs these checks:

- a security audit covering the OWASP top 10, injection and auth
- a performance review covering N+1, memory leaks and complexity
- correctness checks on edge cases, error handling and race conditions
- style checks on naming, structure and readability

The review gives actionable suggestions with code examples. Connecting source control adds extras, such as pulling the PR diff automatically, but the standalone review doesn't depend on it.